**Am I right that Claude's in-chat charts and diagrams don't need to be switched on first?**

Yes. In its March 12, 2026 announcement, Anthropic said that the in-line visualization feature, released in beta in Claude's chat conversations, would be on by default. A visual can come about in two ways. Claude decides for itself when to build one, or you can request one directly. Anthropic's sample queries for a direct request were "draw this as a diagram" and "visualize how this might change over time." After Claude has created something, you can ask for adjustments or to dig in deeper.